**Q: Can I temporarily drop a plugin from a Claude Tag Bundle through the API and just re-add it later?**

Don't count on it, because a removal can be hard to reverse. The Claude Tag API (beta, Claude Enterprise only) can't restore certain plugins after they leave a Bundle, the object that gives Claude tools in Slack. A plugin that's limited to a group of members is one example. For organizations with restricted changes the limit is broader: they might not be able to add back any removed plugin. Accidental removals carry the same risk, since an update replaces the Bundle's full plugin list and drops every ID that you omit.